**Any setup needed to show limits in Claude Desktop?**

*Do I have to build something so users can see their limits in Claude Desktop, or is it automatic with a gateway?*

It depends on which gateway you run. With a Claude apps gateway that sets a spend limit, no further setup is needed for users to see their limits.

Any other LLM gateway has to answer the usage request that Claude Desktop sends. You serve `GET /api/oauth/usage` under the gateway's base URL and reply with that user's limits. Support also depends on how users authenticate and on their app version; with a static API key or the `x-api-key` auth scheme, Claude Desktop doesn't request the limits at all.